**One credential, two different reasons for `400`**

Switching a report's dimension from project to project tag can change why it fails. With project, the Usage and Cost Analytics API answers `400` if any organization being read lacks access to project tags. With project tag, the `400` follows from the credential, and the remedy is to call with the Analytics API key of each child organization. Both behaviors apply to grouping and to filtering in this beta feature, and both describe requests made with a parent organization's key.